**Telling Claude when not to delegate**

Too much delegation is corrected by writing down both sides of the decision in the prompt. Subagents, the specialized helper agents Claude can spawn, are warranted for work that runs in parallel, needs isolated context, or splits into independent workstreams with no shared state. Direct work is right for simple tasks, sequential operations, edits to a single file, and jobs where context must carry from step to step. This helps with models prone to overuse, such as Claude Opus 4.6, and it is the content of Anthropic's sample prompt for subagent usage.